A team that wants its GitHub pull requests checked for logic errors, security vulnerabilities, or broken edge cases can have Claude do the checking, with several agents reading every change alongside its surrounding code. Anthropic's name for this feature is Code Review, and it is offered on the Team and Enterprise plans. It has a limit: because AI performs the review, bugs, vulnerabilities, and other problems can go unnoticed. An empty list of findings is therefore no guarantee that the code is secure or free of errors.